Projected service account tokens are native to a Kubernetes cluster, and they are accepted as a way of authenticating to the Claude API from clusters that are self-managed. For an operator who runs such a cluster and has a pod that needs to call Claude, this token is the identity the pod's workload presents. The path runs through Workload Identity Federation (WIF), the Claude Platform feature for authenticating workloads with short-lived identity tokens from your own identity provider.